Sofia, an administrator at an architecture firm, was told there is a setting that lets terminal users sign in through a browser, but she can't see it on the settings page.

Her firm manages Claude Code in the terminal from the Enterprise Admin Console, and its connection signs in with `broker`, the operating system's Microsoft Entra component that Claude Code can't use. The setting she wants stays hidden until another one is on. With the redirect URI `http://127.0.0.1/gateway-sign-in/callback` registered in Entra and consent and Conditional Access checked, she follows these steps:

1. Go to **Organization settings > Products > Claude Code**.
2. Turn on **Allow sign-in from Claude Code in terminals and IDEs**.
3. Turn on **Allow Claude Code to sign in with the browser instead of the Entra broker**, which now appears.
4. Click **Save changes**.

Claude Desktop keeps using the broker.